**Inner loop for a turn with several browser calls (Python)**

*I'm fairly new to Python agents. Claude returned a list of browser calls and I'm not using the tool runner. How do I go through them properly?*

Track a `failed` flag, starting at `False` for the turn. This is the pattern for the beta browser toolset in the Anthropic Python SDK, where `browser` is your driver and `calls` holds its `tool_use` blocks:

```python
NOT_EXECUTED = "Not executed: an earlier action in this turn failed."

results = []
failed = False
for call in calls:
    if failed:
        results.append(
            {
                "type": "tool_result",
                "tool_use_id": call.id,
                "toolset_name": call.toolset_name,
                "content": NOT_EXECUTED,
                "is_error": True,
            }
        )
        continue
    result = browser.tool_result(call)
    failed = bool(result.get("is_error"))
    results.append(result)
```

The failing call's own result is appended normally. Once the flag flips, later calls skip the browser and get the "not executed" error, so every call ends up with a result.